`migrate`, the `claude-api` Agent Skill's subcommand for updating a codebase to a newer Claude model, reads its scope from ordinary words in the prompt. These three prompts cover a whole project, one directory and specific files, in that order:

```text
/claude-api migrate this project to the latest Claude Opus model
/claude-api migrate everything under src/ to the latest Claude Opus model
/claude-api migrate apps/api.py and apps/worker.py to the latest Claude Opus model
```